**How to Build the Data Files for tres-erp-rule-suggestions**

The tres-erp-rule-suggestions skill in the TRES Finance plugin for Claude Code tells Claude to save fetched data under `data/<org_name>/` in the working directory. Five files go there: `org_info.txt`, `wallets.txt`, `chart_of_accounts.txt`, `existing_rules.txt`, and `transaction_profile.txt`. The last is optional and is skipped if the user says so. These steps cover the other four.

1. **Write `org_info.txt`.** Record the org name, the display name, and the cost basis mode.

2. **Write `wallets.txt`.** Run the query below, and paginate with `offset` if `totalCount` exceeds 500.

```graphql
query {
  internalAccount(limit: 500) {
    totalCount
    results { id parentPlatform identifier name tags }
  }
}
```

Begin with the header `WALLETS (N total):` and list each wallet as `<parentPlatform>:<identifier> (<name>) [tags: ...]`.

3. **Write `chart_of_accounts.txt`.** The filter `isDeleted: false` leaves out deleted accounts.

```graphql
query {
  integrationAccount(isDeleted: false, limit: 500) {
    totalCount
    results { name value type }
  }
}
```

Under the header `CHART OF ACCOUNTS (N accounts):`, group the accounts by type and write each one as `"<name>" (<value>)`.

4. **Write `existing_rules.txt`.**

```graphql
query {
  erp(limit: 1) {
    results { id customRules defaultRule }
  }
}
```

The `customRules` field returns full structured rule objects. For each rule, record its name, a summary of its conditions, and its account assignments.